# Troubleshooting: Retrieve API Key returns only part of the secret (Admin API)

**Symptom.** A migration script calls Retrieve API Key or List API Keys in the Claude Platform Admin API, hoping to copy a key into a deployment. The response describes the key, but it shows only a partly hidden hint where the script expected the full secret.

**Cause.** The endpoints are working as designed. They exist so that organization admins can automate key management, and a masked hint is all they reveal of a secret. The complete value is never part of their responses, so these calls can't supply a key that an application can send.

**Fix.**

1. Open the API keys page in the Claude Console at `platform.claude.com/keys/api-keys` and create a Developer API key, which is the secret that accompanies each request to Claude. If the new key is taking over from a legacy workspace key, make it a personal key or a service account key, and ask an organization admin to create the service account type.
2. Put the new secret where the integration looks for its key. In most cases that place is the `ANTHROPIC_API_KEY` environment variable or an entry in a secrets manager. The Python SDK handles both:

```python
client = Anthropic()  # reads ANTHROPIC_API_KEY
# Or pass a key that you load from a secrets manager:
# client = Anthropic(api_key=key_from_your_secrets_manager)
```

3. Remove the step in the script that tried to read a secret from the Admin API. Calls that only list or inspect keys can stay.

**Exception.** An application on Claude Platform on AWS gets its key elsewhere. That platform uses keys of its own, which are created in the AWS Console.